Before a Zoom integration can receive events, it needs the credentials for its chosen pattern. An SDK Key/Secret with signature generation is what the Zoom Meeting SDK calls for. Server-to-Server OAuth combined with an event subscription is the requirement for Zoom WebSockets. An event subscription in the app config is what Zoom Webhooks need. The Zoom plugin for Claude lists these requirements in its event-subscription guide, found in the GitHub repository anthropics/knowledge-work-plugins.